Connectors in Claude Tag are the tools and API keys that Claude uses to do its work, and admins define them. Across an organization, different API keys can connect to the same service at different permission levels. Anthropic's example involves a data warehouse: Claude might be given read-only access in a general channel and write access in the data team's private channel.